**If Claude approves a PR through Claude Approvals and the author pushes more commits, the approval goes away automatically, doesn't it?**

Normally, but it isn't guaranteed. Claude posts its approving review on one commit, and GitHub can continue to count that review until it's dismissed. When Claude Approvals evaluates the next push, it normally asks GitHub to dismiss the review, and GitHub can refuse. In that case the old approval can keep counting toward your branch's required approvals.

On branches that require approvals, turn on one of these GitHub settings:

- **Dismiss stale pull request approvals when new commits are pushed**
- **Require approval of the most recent reviewable push**